"Will I get a wall of chat text that I have to rebuild myself?" asks Dana, a chief of staff who must circulate a sales update to the leadership team. She needs something that people can open, skim and act on, and she wants to be able to change a sentence or two first.

When Claude creates a sales report from CRM data in Claude.ai, the result is a document that is ready to download and edit. It contains an executive summary, data tables of key metrics with visual indicators, segment-by-segment breakdowns, trend analysis and actionable recommendations.

Dana connects the company's CRM, describes the timeframe, metrics and audience, and asks for a professional document. After Claude produces it, she can download it and make her edits, share it directly, or ask Claude to adjust the visualizations or the analysis.